Five contracts out of two hundred show a different answer on assignment, and the general counsel of a private company asks whether those five are special or simply wrong. The `/tabular-review` skill of the corporate-legal plugin, in the repository anthropics/claude-for-legal, has Claude ask the same question during its normalization pass, the column-by-column read of the finished table. For each `classify` column, meaning one whose answers come from a fixed options list, Claude checks for clusters. The skill illustrates this with two splits. If 180 documents say `consent_required` and 20 say `consent_not_unreasonably_withheld`, that split is probably real. If 195 say `consent_required` and 5 say `freely_assignable`, Claude is told to look at the 5, because they are either genuinely different or misclassified.